**Why thinking shrinks late in a budgeted agent loop**

On Claude Opus 5.6, a long agentic run may show less thinking in its later steps than in its early ones. With adaptive thinking, where Claude decides how much extended thinking to use, this is expected if the loop has a token countdown: thinking tokens are charged against that countdown, so thinking is scaled back as the remainder falls. The countdown comes from `task_budget`, the beta Messages API feature for supported models that is turned on with the `task-budgets-2026-03-13` header.